**What does a Claude message thread *not* remember?**

Three values are never stored by the API for a message thread (beta, header `message-threads-2026-08-12`): MCP server URLs, MCP authorization tokens, and the container `id`. The thread does hold the conversation, `system`, and `tools`, which is why those are sent once.

In practice, `mcp_servers` and `container` have to be included on each request that uses them, continue requests included. Keep `mcp_servers` and the `skills` in `container` the same as on the create request, because both are fixed fields and a change returns `thread_fingerprint_mismatch`. The authorization token is the exception. You can swap in a new MCP token between requests and stay on the same thread.